"How do I know the search didn't just quit early?" A head of business development asks this after receiving a competitor list for a drug her company may license.

The list came from the asset-comps skill in Anthropic's anthropics/life-sciences repository, whose enumeration phase has a stated stopping condition: search until saturation, within the budget set in the skill's SKILL.md file. The phase can end in two ways. In the first, additional searches stop yielding new competitors, which is saturation. While new names keep appearing, the skill tells Claude to keep searching. In the second, enumeration has used its share of the budget.

When the budget ends the phase, Claude is to note in `anomaly_flags` which search strategies were not tried. By reading that field, she can see whether a strategy such as sponsor searches was left untried for lack of budget.